To get a bucket, a KMS key, and IAM roles from one file, deploy it with CloudFormation or Terraform. With any other tooling, expect to create those three pieces individually. Before that, check whether a resource control policy in your AWS organization shuts outside principals out of AWS STS; if one does, the policy update comes first, and if none does, you go straight to the bucket and key. That order is how customer-owned storage for Enterprise Frontier Safeguards (beta) begins on AWS, keeping a Claude workspace's Sealed Safety Data in your account.